**The outcome event came back with fields I never sent. Expected?** *I defined an outcome on a Claude Managed Agents session, and the copy I see has two extra keys.*

Yes, that is normal. Managed Agents (beta) echoes a `user.define_outcome` event back with `outcome_id` and `processed_at`. What you write is the `type`, a `description` of the task, the required `rubric` (inline text or a file ID) and optionally `max_iterations`:

```json
{
  "type": "user.define_outcome",
  "description": "Summarize the open bug reports",
  "rubric": { "type": "text", "content": "Groups reports by component." }
}
```

If your code needs an identifier for that outcome, read `outcome_id` from the echoed event, and make sure a strict parser tolerates both added fields.